**Q: Designing the eligibility function for EFS. I was going to hit Anthropic's list first and filter afterward. Does sequence matter?**

The list match should come last. The Enterprise Frontier Safeguards (EFS) eligibility check runs like this:

1. Confirm that the customer has a direct agreement with you. Only such a customer can be eligible, and anyone else is treated as a customer without EFS.
2. If Anthropic approved criteria of yours in writing, apply them now, ahead of the list.
3. Match the customer against Anthropic's eligibility list on your own systems.

So your function can return early for a customer with no direct agreement. If you have no criteria approved in writing, go from the first step straight to the match.